**Server-side trouble or a faulty request?**

With no string `error` to read, a back end calling the PAR (pushed authorization request) or token endpoint of the Claude Platform OAuth beta sorts failures by status, refreshes aside. Try again after `429` or any `5xx` except `501`, and blame the request for every status outside those ranges. Write the backoff loop yourself, since the automatic retries of an HTTP client might never fire here. Each wait must last at least as long as the response asks, if it includes a `retry-after` header.